Two developers at a small studio run the same Python agent and hit the same `CLIConnectionError`, `Refusing to execute batch script`. Nina uses an x64 Windows desktop, while Joel installed from source on an ARM64 Windows laptop. They assume one shared cause, but they have landed in different cases.

The Python Claude Agent SDK refuses to launch the Claude Code CLI from a batch script, and the refusal shows up in two situations. In the first, `ClaudeAgentOptions(cli_path=...)` names a `.bat` or `.cmd` file; Nina had set it to npm's `claude.cmd` shim. In the second, the install has neither a bundled nor a native `claude.exe`; on Joel's laptop the npm shim is the only `claude` on `PATH`.

Nina removes `cli_path` or aims it at a `claude.exe`. Joel installs Claude Code natively in PowerShell with `irm https://claude.ai/install.ps1 | iex`.